`trade-study-report`, a skill in the Claude for Manufacturing plugin, reports two kinds of flaw in a trade study matrix instead of quietly fixing them. If the criterion weights don't sum to 100, it says so and does not normalize them silently. If an option has no score on some criterion, it reports the gap and never imputes a score. The skill treats an unscored cell as a finding, not a zero.